Two days before a music festival opens, its schedule-helper chatbot goes silent. The organizers had set their own monthly spend limit on the Claude API, and rehearsal traffic used it up. The developer on call needs to know whether they must wait.

When usage reaches a self-set spend limit, requests return HTTP 400 with error type `invalid_request_error`, and the message states when access resumes. Reading that message tells her how long the outage lasts if nobody acts.

Waiting is optional. Raising or removing the limit restores access sooner. To raise the organization's limit, she opens Spend limits in the Claude Console (`platform.claude.com/spending/spend-limits`), clicks **Adjust limit** or **Set limit** next to **Monthly spend limit**, and enters a higher value. That value cannot exceed the cap of the organization's current usage tier.